**Which playbook stage runs without a person starting it?**

Running Claude with nobody there to kick off the work calls for something that judges each step's output. Claude Academy's AI-native SDLC playbook places an independent confidence gate between stages for this purpose. The gate can be a deterministic check or an adversarial reviewing agent, and it either lets the prior stage's output move forward or escalates it to a human. This headless, autonomous way of closing the loop belongs to Stage 6: Maintain, and it differs from the stages before it, each of which has to be started by a person.